# Worked Example: A Developer Asks About Breakout Rooms in Component View

A developer embedding Zoom meetings in a web app asks, "How do I create breakout rooms in Component View?" This is the kind of question targeted by "Web Component View: Breakout Rooms (What's Possible)", a Meeting SDK web reference in the partner-built Zoom plugin from Anthropic's knowledge-work-plugins GitHub repository. The exchange below is illustrative and follows the order that reference lays out.

**Context comes first.** The reply asks whether the developer is host or participant, and whether the app uses Client View (`ZoomMtg`) or Component View (`ZoomMtgEmbedded`). The developer answers that they are the host and that the app uses `ZoomMtgEmbedded`.

**Intent is next.** For someone on Component View, the recommended answer pattern is to confirm whether they are trying to automate breakout rooms or just use the built-in UI. This developer wants the app's code to create the rooms and open them, which is automation.

**Automation triggers two more checks.** The reply asks for the exact SDK version, pins down the view, and then confirms whether the needed API exists for that view.

**The conditions are stated plainly.** The reference describes breakout rooms as host-controlled. Programmatic creation, opening and closing often depend on holding the host or co-host role, on the meeting having breakout rooms enabled, and on the view type supporting the APIs, even when the SDK UI supports breakout rooms. As host, this developer meets the role condition. Whether the meeting has breakout rooms enabled and whether Component View supports the needed API remain to be confirmed.